A developer scanning captured Claude Messages API traffic may find requests to Claude Fable 5.2 with no `thinking` key and assume that thinking was off. On that model the assumption is wrong. Such a request behaves like one that names the type explicitly, because in the absence of the key Claude Fable 5.2 already runs with `{"type": "adaptive"}` thinking.